**`invalid_grant`, `invalid_scope`, and what remains to test**

`invalid_grant` is what the operator's test of the `agent_id` check expects, and `invalid_scope` is what the test of the `scope` check expects. The operator of a self-hosted Claude Managed Agents deployment tries nothing else, so the remaining checks on workload authorization grants have to be confirmed in the configuration. The MCP server needs two trials of its own: a working token with two letters near its end swapped, then a valid token for another audience. Each must get `401`.